**Choosing a tool for work that several people need to redirect**

Marguerite manages a product launch. Five colleagues need to watch a status report take shape and correct it as facts change. She knows of Cowork, Claude Code and Claude Tag and is unsure which to use.

Claude Tag is the one built for this. It runs in Slack channels with the team's access, meaning service-account credentials that an admin sets per channel. Everyone in the channel sees the work, which makes it the best fit for shared work the team should see and steer.

Cowork, in claude.ai chat, and Claude Code, in a terminal or IDE, both run on one person's access, and only that person sees the work.

Marguerite posts a message containing `@Claude` and her request in the launch channel. Any colleague can then reply in the thread to add context or change direction.